JWT App Type and JWT signature are two different things in Zoom's platform, and the bot authentication reference in the Zoom plugin for Claude calls mixing them up "the #1 source of confusion." The JWT App Type is a kind of Zoom app for REST API authentication; it is deprecated and was migrated to Server-to-Server OAuth. The JWT signature is a token generated from SDK credentials to authenticate the Meeting SDK, and it is still required and not deprecated.